A developer building a warehouse robot scheduling dashboard needs the Claude API to authenticate with his self-hosted trace collector. His habit from quick scripts is to put the key in the URL, and he also expects to look it up in the settings later.

For a Claude API OpenTelemetry destination, the configuration that tells the API where to send spans, the key belongs in **Request headers**. These are the headers the API sends with each request to the endpoint, such as the observability platform's API key header. Credentials go only in header values, so the URL and header names stay free of secrets. An example:

```
authorization: Bearer YOUR_OBSERVABILITY_API_KEY
```

After he saves the destination, the Claude Console does not display header values again. He keeps his own copy of the key if he will need it later.